**Still beta, and only on the Claude API?**

*My recollection is that Claude's memory tool is a beta feature and missing from the cloud providers. We deploy on Amazon Bedrock and Microsoft Foundry. Can we use it?*

You can. The memory tool is an Anthropic-provided tool, and its status is stable on both of your platforms. The platforms with stable status are the Claude API, Amazon Bedrock (including bedrock-runtime), Claude Platform on AWS, Claude Models on Google Cloud (both Anthropic managed and Google managed), and Microsoft Foundry. It is available on all Claude 4 and later models, among them `claude-opus-5-6`, `claude-sonnet-5-6` and `claude-haiku-5-5`. The tool itself needs no beta header, although the SDK memory helpers and tool runners live in each SDK's beta namespace.